**Location, timing and consumption control without the built-in features**

Choosing where the model runs, starting sessions on a timetable, and watching what a session consumes are all done differently with the Claude Managed Agents beta on Amazon Bedrock. The prefix of the model ID, for example `us.` in `us.anthropic.claude-sonnet-5-5`, sets the location. Amazon EventBridge Scheduler starts the sessions. Your application follows each session's `usage` field, which is `Usage` in C# and Go. These three methods stand in for the inference geo setting, scheduled deployments and session budgets, which Amazon Bedrock doesn't offer.